**Q: What goes into the P&L narrative that month-end-prep writes?**

The month-end-prep skill in Anthropic's Small Business plugin gives its profit and loss narrative six parts:

1. The headline is one sentence.
2. Revenue explains what drove the number, naming products, services or customers if the data shows concentration.
3. Gross margin says whether it held, rose or compressed, and the main reason.
4. Key expenses gives one sentence to each line that moved more than 10% month over month or is outside the normal range.
5. The bottom line compares net income with the prior month, and Claude asks whether the owner has a target to compare.
6. The watch list names 1–3 things to monitor next month.